**Do I pass a file path somewhere to get Claude's token count for a document in Python? I was hunting for a file argument.**

You read the file yourself and send what's inside it. With the Anthropic Python SDK, the file's contents become the `content` of a user message passed to `client.messages.count_tokens`, and the result comes back in `input_tokens`:

```python
from anthropic import Anthropic

client = Anthropic()
resp = client.messages.count_tokens(
    model="claude-opus-5-6",
    messages=[{"role": "user", "content": open("CLAUDE.md").read()}],
)
print(resp.input_tokens)
```

Here `open("CLAUDE.md").read()` supplies the text, so change the name to point at your own document. The call goes to the Claude API's `count_tokens` endpoint, whose counts are model-specific, so use the model ID you intend for inference.